**Which setting picks where a Managed Agent's tools actually run?**

I looked at my agent definition and can't find it. Is this even configurable in Claude Managed Agents?

**Answer:** It is set on the environment, which every session references through `environment_id`. The field is `config.type`. With `"cloud"`, tools execute in containers in Anthropic's infrastructure, and Anthropic handles scaling, container lifecycle and work orchestration. With `"self_hosted"`, tool execution runs in your own infrastructure:

```ts
config: { type: "self_hosted" }
```

The two types are not interchangeable in every respect. Under `"self_hosted"`, resource mounting (`file` and `github_repository`) and memory stores behave differently than under `"cloud"`, and the `networking` block does not apply. The agent loop stays on Anthropic's side with either value.